The prefix check, which verifies that a Claude API conversation is unchanged before a replayed thinking block, exposes a weak spot when each model in a conversation has its own `system` or `tools`. Keep each model's last version, but expect failure where one model runs the check on another model's blocks. With `adaptive` thinking, set `prefix_mismatch_behavior` to `"drop_block"` on that model's requests. Without `adaptive` thinking, move to one shared `system` and `tools` and delete all earlier thinking once.